Pega Blueprint is an AI-powered application design tool that has a listing in the Claude marketplace on claude.com. The listing carries the tagline "AI-speed application design, built on enterprise-grade best practices." According to that listing, the tool accelerates delivery across the span from early discovery to production go-live, and it keeps governance and best practices front and center while doing so.